Microsoft Foundry has no single encryption-at-rest setup for Claude Code data, because the answer depends on the deployment's hosting option. A deployment is either Hosted on Azure or Hosted on Anthropic. With Hosted on Anthropic, requests route to Anthropic infrastructure, which uses AES-256 disk encryption. Check the hosting option of your deployment first, since that description covers only Hosted on Anthropic deployments.